A chief operating officer planning an AI rollout wants to know which parts of the firm a published framework covers, so that no department is overlooked. Anthropic's guide "The AI investment firm" lays out its new operating model across ten seats, meaning job functions, grouped into three offices. The front office has four: research and diligence, quantitative research, portfolio management and deals, and trading and execution. The middle office has three: risk management, compliance and legal, and operations. The back office also has three: fund finance and treasury, investor relations, and engineering, data, and security. For each seat, the guide lists the work Claude takes on and the work that stays with the team.